The Claude API is not available as the inference provider with the Enterprise Admin Console for Claude Desktop 3P. In this setup, Anthropic hosts the organization's configuration and user list, and Claude Desktop sends every model request to the inference provider that the organization has configured. That provider has to be something other than the Claude API.